The as-tool example run of the support-desk example in anthropics/single-agent-loop-kit took place on 2026-10-09 with `KIT_MODEL=claude-opus-5`, and it had no harness errors. Two full variants were run: the baseline, which is the system as it started, and v1, which calls the `diagnostics` subagent as a tool. Each got two reps (repeat runs) of every task. The eval had seventeen tasks at the time, t01 to t17, so each variant produced 34 graded rows and 34 traces. The eval now has nineteen tasks.